A fitness-coaching app changes its coach's saved configuration from two places: a deploy script and a tuning dashboard. To stop them from overwriting each other, the team keeps a lock row in its own database. Claude Managed Agents (beta) offers a built-in check. The saved configuration is an agent, and UpdateAgent (`POST /v1/agents/{agent_id}`) takes an optional `version`.

When the caller supplies `version` (1 or higher), the update uses optimistic concurrency: if the value does not match, the API returns a 409. The dashboard can then fetch the agent again with `GET /v1/agents/{agent_id}` and retry. When `version` is omitted, the update is unconditional and the last write wins, so any writer that leaves it out skips the check. In TypeScript the method is `client.beta.agents.update`; raw HTTP calls need `anthropic-beta: managed-agents-2026-04-01`.